**Your MCP server's tools get longer names behind a gateway**

Put your own MCP server or an AWS Lambda function behind an Amazon Bedrock AgentCore Gateway and it becomes a target. Agents in the Claude Managed Agents beta on Amazon Bedrock get their MCP tools through such gateways, and the gateway chooses the tool names. It writes the target's name first, adds exactly three underscores, and ends with the tool's own name. The resulting pattern is:

```text
<target>___<tool>
```